**I assume OffDeal's engineers had to code up the slide-deck feature for Archie, since bankers don't usually build AI tools?**

A banker built it, not an engineer. When the investment bank OffDeal needed branded presentations from Archie, its agent on the Claude Agent SDK, a banker created the skill (a self-contained set of instructions) by teaching Claude the firm's design system: fonts, margins, indentation and 20 different slide templates. CEO Ori Eldarov said in Anthropic's case study: "End-to-end, no engineering was required, and now every banker on the team can use it. We've created hundreds of decks since then." Each deck takes about an hour with Archie, compared with the 30 to 40 hours a traditional team would spend on research, production and review cycles.